CarGurus, a plugin for Claude that helps people find new or used cars, lets users explore the vehicle listings that match their search. Its Claude marketplace page names four kinds of information that come with those matching listings: high-quality photos, full vehicle specifications, safety information and dealer details.